The Files API works on Microsoft Foundry only for Claude deployments hosted on Anthropic. Code execution, Agent Skills and programmatic tool calling have the same restriction. Send a request that uses any of these four to a deployment hosted on Azure and the response is a `400 Bad Request` error, which is by design. Claude Code accounts for this on its own: it detects deployments hosted on Azure and automatically adapts its feature set.